Five Zoom APIs deal with viewing and exporting whiteboard content. Three concern sessions and activity (List whiteboards sessions, List whiteboard sessions activities, Download Whiteboards activity file), and two concern exports (Get whiteboard export generation status, Download whiteboard export). The classic OAuth scopes reference in the Zoom plugin for Claude, part of anthropics/knowledge-work-plugins, places all five under `whiteboard_content:read` and places the same five under `whiteboard_content:read:admin`, which applies to the account's whiteboards.